Marisol has just taken over the online shop and the checkout counters of a garden centre, and both run on StoreConnect. She uses Claude already and wonders whether one add-on covers the website and the tills together, so that she doesn't need separate help for each.

StoreConnect Agent Skills covers both. It is a plugin listed in the Claude marketplace at claude.com/marketplace/plugins/storeconnect-agent-skills, and its listing describes it as "Portable skills and specialist agents for building, reviewing, and operating StoreConnect storefronts and point of sale (POS)." That description names three kinds of work, which are building, reviewing and operating, and two places where the work happens, the storefront and the point of sale. To get the plugin, Marisol opens its marketplace page and selects "Add to Claude".